A developer who wants to see four Claude Managed Agents features working together can study one sample app. It streams each turn live (`event_deltas`), controls where vault credentials enter a request (`injection_location`), overrides agent settings per session (`agent_with_overrides`), and has a second agent review the plan (`multiagent` coordinator). The app is a Next.js chat about trips around any US national park, and Anthropic publishes it as the road trip planner quickstart in `anthropics/claude-quickstarts`, under `managed-agents/roadtrip-planner`.